**Claude apps gateway sign-in and the Claude Code startup settings fetch**

Claude Code clients signed in through a Claude apps gateway fetch settings from the gateway and wait for that startup fetch regardless of `forceRemoteSettingsRefresh`. If the gateway returns `401` to an attended interactive launch while the setting is off, the gateway has ended that sign-in. Claude Code prints `Cloud gateway session expired — run /login to reconnect.` and opens the session signed out of the gateway until the user runs `/login`. Any other failure, or a failure in any other kind of launch except a `claude auth` subcommand, makes the client exit with an error.